**`CLAUDE_STREAM_IDLE_TIMEOUT_MS` with a `provider: anthropic` upstream in Claude apps gateway**

`CLAUDE_STREAM_IDLE_TIMEOUT_MS` should be raised for developers when turns with a long thinking pause fail on a `provider: anthropic` upstream of Claude apps gateway. Claude Code ends a stream that delivered its first response event and then carried only keepalive pings, and it re-sends the request without streaming. Each reply then takes longer than the gateway's `timeouts.upstream_ttfb_ms` wait or the proxy's timeout. The proxy logs one or two requests, each open for about 20 minutes, then `502` or `504` errors.